# Field Guide: Unfamiliar Folders in the Claude Desktop on 3P Data Directory

An administrator who opens the application-data directory of Claude Desktop on third-party (3P), the folder named `Claude-3p`, meets several folders that aren't conversation history.

| Folder | What it is for |
| - | - |
| `claude-code/` | The Claude Code binary. |
| `claude-code-fixed/` | On macOS, a copy of the binary that Code sessions can start from. |
| `claude-code-vm/` | A Linux build of Claude Code for Claude's virtual machine (VM). |
| `vm_bundles/` | The cached VM workspace bundle, and the data disk that the app creates for tasks' home directories inside the VM. |
| `import-bundles/` | A Claude Desktop export, unzipped, that a user chose to import. |
| `configLibrary/` | Configuration authored locally in the in-app configuration window. |
| `scratch-workspaces/` | Private working folders for Code sessions started with no folder chosen. |

Two of these need more than a line. The files in `configLibrary/` can contain API keys, which are encrypted where the device's secure storage is available to the app. A managed profile can replace this locally authored configuration.

A folder in `scratch-workspaces/` has a lifetime that depends on how its session ends:

- If the user deletes the session, the folder and its files go about a week later.
- If automatic deletion of idle sessions deletes the session, the folder goes with it.
- If another session still uses the folder, it stays.
- If a scheduled task runs in the folder, it stays unless automatic deletion deletes the session. With `codeSessionRetentionDays` set, it stays only as long as the task's creation or last run is inside that period.